Helm or Docker Compose stops mattering for the fingerprint step once an MCP tunnel install in Claude Enterprise serves your own server certificate. In that situation, on release 3.0.0 or newer, find the certificate authority (CA) whose signature is on the install's deployed `tls.crt`, go to the directory with that CA's `ca.crt`, and compute its SHA-256 fingerprint there. One command covers any deployment:

```bash
openssl x509 -in ca.crt -noout -fingerprint -sha256 | cut -d= -f2 | tr -d : | tr A-F a-f
```